**Our reverse proxy puts every internal tool under one hostname with a subpath, over plain HTTP inside the network. So for self-hosted Claude Managed Agents I planned `console.url: http://tools.example.com/cma`. OK?**

That value breaks both rules for the setting. `console.url` (`CMA_CONSOLE__URL`) is the address where people open the console on your server, and risk detection alert emails link to it. First, it can't include a path, so `/cma` isn't allowed. Second, it has to use `https`. The exception for plain `http` covers only `localhost` and loopback addresses, and an internal hostname such as `tools.example.com` is neither. Fixing just one of the two problems still leaves an invalid value. A value that meets both rules looks like this:

```yaml
console:
  url: https://cma.example.com
```